Jun is building a Rust viewer for his game studio's Managed Agents sessions. One tab should page through a session's events, and another should take them in as a stream. He had planned to fake the second tab by repeating the first tab's request in a loop.

The Anthropic Rust SDK has a method for each tab on the beta resource `client.beta().sessions().events()`. `list(EventListParams)` sends `GET /v1/sessions/{session_id}/events` and returns `Page<BetaManagedAgentsSessionEvent>` when awaited, which suits the paged tab. `stream(EventStreamParams)` sends `GET /v1/sessions/{session_id}/events/stream` and returns `EventStream<BetaManagedAgentsStreamSessionEvents>`, which suits the streaming tab. The item types differ: pages hold `BetaManagedAgentsSessionEvent`, while the stream carries `BetaManagedAgentsStreamSessionEvents`. Jun's rendering code has to accept both types.